About one week, down from the months a team would normally need for similar work, is the migration time reported in Anthropic's Jane Street case study. The project was a large Python application built by one of the firm's researchers. He first reorganized the sprawling code into a clean structure and afterward moved the codebase to a more robust language. The model he used was Claude Fable.